An aquarium-care chatbot's Claude test questions carry home-made labels such as "dev" and "final", plus extra columns for tank size and water type. The developer needs somewhere to put both in an eval report.

The hillclimb state schema v2 defines `state.json`, which an adapter produces and the `report.html` renderer reads, and each test case in it is an `Example`. The optional `split` field assigns the case to a data split and accepts only `"train"`, `"val"` or `"test"`, so the adapter has to translate the custom labels into those values. The extra columns go in `meta`, an optional object for arbitrary sidecar data.

```json
{
  "id": "tank-12",
  "prompt": "Why is my water cloudy?",
  "split": "val",
  "meta": { "liters": 60, "water": "fresh" },
  "results": { "baseline": [] }
}
```